**Q: What's in each competitor's profile in a competitive brief?**

The competitive-brief skill in Anthropic's Marketing plugin, published in the knowledge-work-plugins repository, gives every competitor a profile with six parts:

1. Company overview
2. Messaging analysis
3. Product/solution positioning
4. Content strategy
5. Strengths
6. Weaknesses

The company overview states what the competitor does as a one-sentence positioning, identifies its target audience, notes size or stage indicators such as funding and employee count (if available), and lists key recent developments. These profiles form the second part of the brief, following the executive summary.